Scheduled tasks and reminders hold back automatic deletion of a project's idle chats and tasks in Claude Desktop on third-party (3P) 20.10192.0 or later. A scheduled task in the project that is on keeps them, unless the administrator sets `scheduledTasksEnabled` to `false`. A reminder that the user set on one of the project's threads keeps them until the retention period has passed after the reminder's time. In version 20.12914.0 or later, a reminder that Claude set in one of the project's tasks has the same effect.